Several levels can add standing guidance for Claude in one Slack channel, because Claude Tag joins every level's text, broadest first. The Claude Tag API (beta, for Claude Enterprise organizations) therefore reports the origin as a list in that same order, empty if nobody contributes text. With `include_inherited` left at `false`, the list can't name anything beyond the channel or workspace itself. This list is the entry in `sources` for the `instructions` setting.